Finance wants to know what each answer from a furniture-assembly help bot costs, so its developer opens the test report. The cost column says `$0.000` from top to bottom, and a panel above it lists something called `m3_strict`.

Both are known problems in the Eval table of the claude-api skill's full eval viewer. Perf columns, which carry performance figures such as cost, should hold non-trivial values. A column full of `$0.000` or `0` doesn't mean that the calls were free. It means that the runner never emitted that field, so the runner must be changed to write it.

The metric panel above the table should read cleanly without explanation. A cryptic metric id like `m3_strict` is fixed by giving that metric a `label`. With both changes made, the developer rebuilds `report.html` and looks again.